Early in a chat, a third-grade co-teacher mentions that two students are new to English and another has a 504 accommodation. Later she asks for below, at and above grade-level versions of a science lesson, stating exactly what she wants without repeating those details.

Anthropic's k12-lesson-differentiation skill (repository anthropics/k12-teacher-skills) is written so the earlier remarks still count. It has Claude run a silent learner needs check every time before generating, even when scope is already specified. Claude scans the conversation for any mention of ELL (English language learner) levels, WIDA levels, IEP goal areas, 504 accommodations or specific student needs. Whatever it finds goes into the tier design, especially the Below tier for students below grade level. One wording rule applies: the skill says to write "home language" rather than a specific language unless the teacher names one.